**What exactly is a "deployment" in Claude Managed Agents? I already have an agent, so why is there another object?**

A deployment in Claude Managed Agents is a configured instance of an agent. It binds that agent to everything required to run it autonomously: an environment, credentials, initial events and, optionally, a schedule. A deployment named "Daily order report", for instance, can point at one agent version, name the environment where its sessions run, list vault IDs, carry an initial user message such as "Compile yesterday's orders into report.md." and hold a cron schedule. The schedule is the part described as optional. In the Claude API the object is `BetaManagedAgentsDeployment`, used with the beta header `anthropic-beta: managed-agents-2026-04-01`.